Users of Mei's data-analysis app press Stop on a slow query, the spinner disappears, and the helper process keeps grinding away. Her Stop button only discards the pending result on the app's side and tells the helper nothing.

The helper is a Model Context Protocol (MCP) server on the stdio transport, launched by the app as a subprocess. Stdio is a single shared bidirectional channel, so there is no per-request stream she could close to signal the stop. Specification version 2026-07-28 requires an explicit message: to cancel an in-flight request, the client MUST send a `notifications/cancelled` notification that references the request's ID.

The server has duties as well. It SHOULD stop work on the cancelled request as soon as practical, and it MUST NOT send any further messages for that request. Mei wires Stop to write the notification to the server's `stdin`.